Before a conference, an organizer has to collect a speaker's slide deck, a floor plan sketched in Drive and a small automation script, and she needs to know which file formats each can be saved as. The google-drive-api skill in Anthropic's claude-tag-plugins repository gives the allowed targets for the Google Drive API v3 `files.export` endpoint by source type.

Google Slides export to `text/plain`, `application/pdf`, `application/vnd.oasis.opendocument.presentation` or `application/vnd.openxmlformats-officedocument.presentationml.presentation` (.pptx). Drawings export to `image/png`, `image/jpeg`, `image/svg+xml` or `application/pdf`. An Apps Script project has a single target, `application/vnd.google-apps.script+json`. So the deck can become a .pptx, the floor plan a PNG, and the script a JSON export.

The allowed export formats can also be queried live from the API:

```
GET /about?fields=exportFormats
```